Tobias runs the Claude apps gateway for several hundred developers on a Postgres database that serves nothing else. His finance team has just had spend limits switched on, and he wants to know whether the database settings he never touched still suit busy hours.

The setting to review is `max_connections` in the `store` block of `gateway.yaml`. It sets the size of the Postgres connection pool, and it defaults to `5`. The number applies per replica, so each gateway replica has a pool of that size. Spend limits matter here because, once enabled, the gateway performs a few database operations for every inference request. For a dedicated database under load, raise the value, staying within what the gateway's "Size the connection pool" guidance allows. Tobias checks that guidance before choosing his number:

```yaml
store:
  postgres_url: ${GATEWAY_POSTGRES_URL}
  max_connections: 10
```